An alert that fired as part of an incident could show up twice in an oncall handoff report: once in the incident's block and once in the table of alerts. The report counts it only in the incident block and leaves it out of the table. The `oncall-handoff` skill's report template, in the claude-tag-oncall plugin of anthropics/claude-tag-plugins, names this rule "One home per item."